Keeping Ruby code consistently formatted can happen at two moments: when a file is saved or when formatting is requested. Two further abilities belong to the same formatting support, namely range formatting and on-type completion of `end` tokens. In Claude Code, these come from the Claude marketplace plugin that integrates the Ruby Language Server, which goes by the name Ruby LSP.